**Recipe: sorting thinking-block reports by cause in Python**

Preserved thinking ties each `thinking` block to its conversation and model. With the `thinking-binding-controls-2026-08-01` beta header, the Claude Messages API lists dropped or failing blocks in an `input_transformations` array. This function takes a message already parsed from JSON and groups the block paths by cause.

```python
CAUSES = {
    "prefix_binding_mismatch": "history_edited",
    "model_binding_mismatch": "model_switched",
    "organization_binding_mismatch": "other_account",
}
TYPES = {"thinking_dropped", "thinking_mismatch_allowed"}

def sort_reports(message):
    groups = {}
    for entry in message.get("input_transformations", []):
        cause = CAUSES.get(entry.get("reason"))
        if entry.get("type") not in TYPES or cause is None:
            continue  # later checks add values
        groups.setdefault(cause, []).append(entry["path"])
    return groups
```

**What to pass in.** For a non-streamed call, pass the response body. For a stream, pass the `message` object from the `message_start` event, where the array arrives. It shows up a second time, in the final `message_delta`, only if a server-side model fallback happened mid-stream.

**How to read each group.** `history_edited` means that something already sent changed between requests, and this group deserves a bug ticket. `model_switched` means the conversation moved to a model that cannot read the block, which is no fault in your code. `other_account` covers a block from Claude Fable 5.2, Claude Mythos 5.2, Opus 5.6, Sonnet 5.5+ or Claude Haiku 5.5 that was sent by another account.

**Limits.** The `continue` skips unrecognized types and reasons on purpose. An empty result is also what you get when the beta header was left off, since the field is then absent and drops are silent, so confirm that the header goes out.